Whether you pin digests yourself depends on where your images came from. On a Helm deployment of the MCP tunnel stack in Claude Enterprise, images copied unchanged into your own registry rely on the chart's digests, so you change just `repository` under both `gateway.image` and `tunnel.client.image`. If you built the images for a forward proxy, you add `digest` next to `repository`. In both cases, list the Secret that the cluster pulls with under `imagePullSecrets`.